# Forum thread: "Does Claude web search behave the same everywhere?"

**Question.** Our company has three teams. One uses Claude Managed Agents, one runs Claude on Google Cloud, and one is on Microsoft Foundry. Can we publish a single internal setup for web search?

**Accepted answer.** Not quite, because each team has a different constraint.

*Managed Agents team.* Web search needs no enabling, as it comes switched on in the agent toolset. What that team cannot use is `max_uses`, `citations` or `cache_control`. Messages API callers are in the opposite position: they add a `web_search` entry to `tools` and place `max_uses`, domain lists and `user_location` on it.

*Google Cloud team.* Find out who manages the deployment. Claude Models on Google Cloud (Anthropic managed) include dynamic filtering, where Claude runs code to drop irrelevant results before they fill the context window. The Google-managed offering is limited to basic `web_search_20250305`.

*Foundry team.* Web search is stable on Microsoft Foundry, listed with basic `web_search_20250305` only. Deployments hosted on Anthropic can use dynamic filtering, as can the Claude API and Claude Platform on AWS.

**Follow-up.** Which models can we allow?

**Reply.** These IDs support the tool: `claude-haiku-4-5-20251001`, `claude-haiku-5-5`, `claude-sonnet-4-6`, `claude-sonnet-5`, `claude-sonnet-5-5`, `claude-sonnet-5-6`, `claude-opus-4-5-20251101`, `claude-opus-4-6`, `claude-opus-4-7`, `claude-opus-4-8`, `claude-opus-5`, `claude-opus-5-5`, `claude-opus-5-6`, `claude-mythos-preview`, `claude-mythos-5`, `claude-mythos-5-1`, `claude-mythos-5-2`, `claude-fable-5`, `claude-fable-5-1` and `claude-fable-5-2`. For `claude-mythos-preview`, web search is supported on the Claude API, Google-managed Google Cloud and Microsoft Foundry.